**What's this extra sentence about `anthropic-beta` at the end of my thinking-block error?**

The Claude API adds it to the 400 "bound to a different conversation" error when the request carried no beta header:

```text
That setting requires the `thinking-binding-controls-2026-08-01` value in the `anthropic-beta` header.
```

"That setting" is `thinking.block_binding.prefix_mismatch_behavior`, which the error suggests setting to `"drop_block"` so that invalid thinking blocks get dropped. Models with preserved thinking, such as `claude-opus-5-6`, raise the error when content before a thinking block has changed.

Add `anthropic-beta: thinking-binding-controls-2026-08-01` to the request. If you already send it and the sentence still appears, the header never reached the API. A proxy or library between your code and the API might have removed it.